**Q: For a Zoom Meeting SDK Linux bot in a multi-stage Docker build, I figure the final image only needs the compiled binary from the build stage. Correct?**

No, the binary is only half of what gets copied. In the Docker pattern from the partner-built Zoom plugin (anthropics/knowledge-work-plugins), the runtime stage takes two things from the `builder` stage: the built bot binary and the SDK's shared libraries.

```dockerfile
FROM ubuntu:22.04
COPY --from=builder /app/build/meetingBot /usr/local/bin/
COPY --from=builder /tmp/lib*.so /usr/local/lib/
```

The binary, called `meetingBot` in this example, lands in `/usr/local/bin/`. The `lib*.so` files come from `/tmp`, where the builder unpacked the SDK archive, and go to `/usr/local/lib/`.